Zero user profiles in a Claude Platform list response can still be the middle of the list. The same goes for a response that holds some profiles but fewer than `limit`. For example, a job collecting restricted and banned end customers could receive an empty page before the list ends, and stopping there would be premature. The condition for ending the loop is found in one field: keep requesting pages until `next_page` is `null`.